**Textbook passage: when several Claude API credentials are present at once**

A developer's laptop often ends up with more than one way to authenticate to the Claude API. Suppose that a developer once created a key in the Claude Console and exported it from a shell profile as `ANTHROPIC_API_KEY`. Later the same developer ran `ant auth login`, the sign-in command of the `ant` CLI, which stores a short-lived access token for one workspace.

The key deserves a precise name. The Console's **API keys** page calls it an "API key", and what that label means is a Developer API key, the kind that calls Claude. It comes in types such as personal keys and service account keys.

With both credentials available, the environment variable wins. Once `ANTHROPIC_API_KEY` is set, the Claude SDK and the CLI use it and stop there: they don't look for a CLI sign-in. The same holds on a server configured for Workload Identity Federation, the method that gives workloads short-lived tokens. The variable hides that setup too.

One source ranks higher still for the SDK. If the program passes a credential to the SDK in code, that credential comes before `ANTHROPIC_API_KEY`.

| What is present | What the SDK uses |
| --- | --- |
| A credential passed in code and `ANTHROPIC_API_KEY` | The credential passed in code |
| `ANTHROPIC_API_KEY` and a CLI sign-in | `ANTHROPIC_API_KEY` |
| `ANTHROPIC_API_KEY` and Workload Identity Federation | `ANTHROPIC_API_KEY` |

The table covers only these pairs. The complete precedence order ranks every credential, and `ANTHROPIC_AUTH_TOKEN` is among them.